**Where the `calc` in `mcp__calc__add` comes from**

Giving Claude an add tool and a multiply tool in the Python Agent SDK takes two steps: bundle the `@tool`-decorated functions into a server, then register that server in the options. In the allowed name `mcp__calc__add`, the middle part is the dictionary key chosen in `mcp_servers`. The string `"calculator"` passed as `name` to `create_sdk_mcp_server()` doesn't appear in `allowed_tools`.

```python
from claude_agent_sdk import create_sdk_mcp_server, ClaudeAgentOptions

# add and multiply are functions decorated with @tool
calculator = create_sdk_mcp_server(name="calculator", version="2.0.0", tools=[add, multiply])

options = ClaudeAgentOptions(
    mcp_servers={"calc": calculator},
    allowed_tools=["mcp__calc__add", "mcp__calc__multiply"],
)
```